**Orshot and Template-Based Rendering**

Orshot is an API for automated image, PDF and video generation from templates. The method separates design from content. A template is designed once, either in the Orshot studio or via Claude. After that, new data is supplied each time an asset is needed, and Orshot renders an on-brand image, PDF or video from the template. Rendering here means turning a template and a set of data into a finished file.

The Orshot connector, listed in the Claude marketplace, brings this system into Claude. Its stated purpose covers three activities: automating videos, PDFs and images from templates for marketing, posting to social platforms, and tracking and growing engagement.

Orshot's listing makes two claims about how the service behaves. The first concerns predictability. Orshot describes its rendering as deterministic template rendering, and explains the term this way: "your template plus your data produces the same output every time." By that account, rendering one template twice with identical data yields identical results, and the output changes when the template or the data changes.

The second claim concerns where the work takes place. According to the listing, every action taken through the connector happens in the user's own Orshot workspace, isolated to that user's account via OAuth, the authorization method by which the user grants the connector access. A template that Claude designs or renders through the connector is therefore handled inside the workspace of the account that authorized the connection.